In-place conversion does not exist for Claude Platform on AWS, the Anthropic-operated Claude API platform billed through AWS Marketplace. An Anthropic organization you already have, a first-party Claude API organization for example, cannot be turned into a Claude Platform on AWS organization. Treat the move as a cutover from the old organization to a new one. The first action in that plan is creating the new organization, which you do by signing up through the AWS Console.